The Intuit Accountant Suite connector brings two things into Claude: the books a firm keeps for its clients and the firm's own permissions. Its listing in the Claude marketplace claims two benefits from this. The firm gets routine work done faster, and it has more capacity left for advisory work. The connector is aimed at accounting and bookkeeping firms working on QuickBooks client books.